**The Design systems page is missing from Settings**

*Hi! I use Claude Desktop on third-party (3P) at work. Last week I added our brand folder under Settings, and today I wanted to make a different one my default, but the whole page is gone. Did I break something?*

Ask your administrator whether design systems were turned off. When `artifactsDesignSystemsEnabled` is set to `false` (a key that requires Claude Desktop 19.9903.0 or later), Claude Desktop hides **Settings > Design systems**. While that page is hidden, you can't add, update or remove a design system, and you can't change your default one. A design system is the set of brand and style templates that Claude follows for designs and slides. Turning the feature off deletes nothing.